**`AskUserQuestion` and `ExitPlanMode` in PermissionRequest hooks**

`AskUserQuestion` and `ExitPlanMode` are two Claude Code tools that need extra care in a `PermissionRequest` hook, the hook that can allow or deny a tool permission request on the user's behalf. When the hook allows a call to either tool, its `decision` object needs the `updatedInput` field along with `behavior: "allow"`. That field holds the tool's input parameters and replaces the entire input object, so unchanged fields belong in it too.